**Q: Our finance lead needs to see invoices and spend limits in our Claude Enterprise organization. Do I have to make her an Owner?**

No. On Claude Enterprise plans, a custom role with the Billing admin permission opens two pages in organization settings. The Billing page holds the plan, seats, addresses, and invoices. The Usage page holds spend limits, credits, and extra usage. Either level of the permission, View ("Can view") or Manage ("Can manage"), opens both pages.

If she only needs to look, choose View, which shows the same pages with the controls disabled or read-only. Set the permission on the Permissions tab of the role editor, assign the role to a group she belongs to, and set her role to "Custom," because admin permissions apply only to members with that role.